**Can a private message get around the limit?**

Dana, a support agent at a software company, lost the ability to call on Claude in her team's Slack channel after an Owner tightened access. She figured she could message Claude directly instead, since a DM isn't a channel.

That route is closed too. In Claude Tag, which runs Claude in Slack, the restriction on who can use Claude governs direct messages as well as channels. This holds for both versions of the setting:

- On Team plans, **Restrict to your organization** limits Claude to people with a Claude account in the organization, outside Slack Connect channels.
- On Enterprise plans, **Restrict to roles with Claude Tag access** limits Claude to members whose role grants the **Claude Tag in Slack** capability.

Dana's company is on Enterprise, so she needs a role with that capability before Claude is available to her in either place.